**I add users with `workspaces.members.add`. Same call for a service account?**

A service account joins a workspace through a different Admin API method, and the argument order flips. In the Python SDK, a person is added from the workspace side, so the workspace ID comes first:

```python
client.beta.organization.workspaces.members.add(
    ws.id, user_id="user_...", workspace_role="workspace_developer"
)
```

A service account is added from its own side, so its ID comes first and the workspace is a keyword argument:

```python
client.beta.organization.service_accounts.workspaces.add(
    sa.id, workspace_id="wrkspc_...", workspace_role="workspace_developer"
)
```

Here `ws` and `sa` are the workspace and service account objects returned at creation. The second call works only with an `org:admin` OAuth token, and a service account is already in the Default Workspace, so skip the call for that one.